**Answering a tool call that waits for approval (Managed Agents, Rust)**

A built-in or MCP tool call in a Claude Managed Agents session (beta) can pause until the client decides on it. In Rust, the sign is an `AgentToolUse` or `AgentMcpToolUse` event whose `evaluated_permission` equals `Some(Permission::Ask)`. Your own `approve` function asks a person or applies a rule, and it should deny when nobody is watching the run. The verdict, `Allow` or `Deny`, goes back as a `user_tool_confirmation` event. `send` below is a closure around `events.send`.

```rust
use anthropic::types::beta::sessions::events::{
    BetaManagedAgentsAgentEvaluatedPermission as Permission,
    BetaManagedAgentsEventParams as UserEvent,
    BetaManagedAgentsStreamSessionEvents as Event,
    BetaManagedAgentsUserToolConfirmationResult as Decision,
};

match event {
    Event::AgentToolUse(call) if call.evaluated_permission == Some(Permission::Ask) => {
        let allowed = approve(&call.name, &call.input);
        let decision = if allowed { Decision::Allow } else { Decision::Deny };
        send(UserEvent::user_tool_confirmation(&call.id, decision)).await?;
    }
    _ => {}
}
```